**Q: Each cron invocation is a new process, so how does `scheduled_review.py` know whether to start over or continue the last review?**

It looks for a session file. `scheduled_review.py` is the companion script of the Claude Cookbook's scheduled repository reviewer, built on the Claude Agent SDK in Python, and it keeps a file named `.last_review_session` beside itself in its service directory, the directory it runs from.

When that file is absent, the script reviews cold, which means a full review with no session resumed. When the file is present, the script resumes the previous Agent SDK session. The script's `read_state` function holds this persistence, the job that notebook variables did when the cycles ran by hand. Resuming also needs the SDK's local session transcript to survive between cycles.